At a legal aid office, a staff attorney answers to a supervising attorney, then a director, then an oversight committee. He has no general counsel and no partner above him, and he doubts that a tool built for product counsel can reflect how his office works.

Anthropic's product-legal plugin, published in the GitHub repository anthropics/claude-for-legal, covers this case in its `cold-start-interview` skill. When a user selects "Government / legal aid / clinic" as the practice setting, the skill tells Claude to substitute the supervision chain used in that setting, such as supervising attorney, director and oversight committee. The escalation structure itself is kept, and only the roles are relabeled. The skill also has Claude ask about any restrictions on his practice.